**`state/` and disk space in agentpolicy**

`state/` is the directory that holds the agentpolicy ledger in the openshell-policy reference (anthropics/claude-quickstarts), and the README advises giving it a volume of its own and watching it. When the disk fills, everything that writes the ledger fails, apart from `agentpolicy stop`, which still halts what is running and says the stop is not recorded. Two things make the data grow. Allowed requests are logged with no cap, and every connection to a host that no rule names adds a `gateway_draft` line to the ledger, a line that does not count toward the breaker that stops sessions.